**Q: I'd like to try Claude Tag in Slack, but I don't want to begin with something huge that I can't check. Any good starter prompts?**

Pick prompts with a bounded scope or an output you can judge quickly. This one is a discovery task with a fixed-size answer:

```text
@Claude learn what you can about my role from this workspace, then tell me three tasks you could take off my plate this week.
```

Three tasks make a list you can assess in ten seconds and reuse as a menu of next tasks. For something low-stakes, try:

```text
@Claude catch me up on this channel since Monday.
```

"Since Monday" bounds the work, and you can grade the summary yourself because you were there.